`memories.update` is the host-side call for changing a memory in a Claude Managed Agents memory store (public beta), and writes made by the agent itself are recorded the same way. A memory store is a set of text documents that persists across sessions and is mounted at `/mnt/memory/<store-name>/` in the session container. Whatever the agent writes under that mount is persisted back to the store and produces a memory version, an immutable snapshot with the `memver_...` ID prefix. On self-hosted sandboxes the local copy reaches the store through an interval sync.